"It seems to work" is the only verdict that an engineer at a veterinary booking service can give on her new ticket router, which asks Claude to label each message from clinics and pet owners. Her manager wants to know what would count as ready.

For support ticket routing built on the Claude API, the step she needs is to establish success criteria. She defines them together with the support team, and each one gets measurable benchmarks, thresholds and goals.

Seven criteria are standard when a large language model (LLM) does the routing: classification consistency, adaptation speed, multilingual handling, edge case handling, bias mitigation, prompt efficiency and explainability score. They ask whether similar tickets are labeled alike, how fast new categories are picked up, how other languages and unusual tickets fare, whether customer groups are treated fairly, how little context suffices, and how good Claude's explanations are.